**Vault credential matching and constraints**

Vaults in Claude Managed Agents, which hold third-party credentials for sessions, follow two rules at runtime. The first vault that matches wins. When an MCP server has no matching credential, the connection to it is unauthenticated. Three constraints apply to a vault's contents: each credential key must be unique within the vault, keys are immutable, and a vault holds at most 20 credentials. Changing a key requires archiving the credential and creating a new one.